**Q: I wanted the commerce-agents storefront-mcp-server to listen on something other than the loopback address, and I figured changing the host setting would be enough. Isn't it?**

It isn't enough. The storefront-mcp-server in anthropics/commerce-agents refuses any host other than loopback unless you also set `STOREFRONT_MCP_UNSAFE_ALLOW_NO_AUTH=1`. Setting that variable is a statement on your part that your authenticating gateway is in front of the server, so it belongs only in a deployment where such a gateway exists. The README points to `commerce_common.mcp_server` for this behavior. During development, it says to reach the server through an HTTPS tunnel that terminates on loopback and rewrites the `Host` header to `127.0.0.1:<port>`.